**I've set `url_policy` to allow only our own domain, so Claude's browser can't end up anywhere else, right?**

It still can. In the beta browser toolset of the Python and TypeScript SDKs, the URL policy (`url_policy`, or `urlPolicy` in TypeScript) is consulted for `navigate` calls and nothing else.

Two categories go unseen by it. One is the requests a page makes for itself. The other is any page that opens without a `navigate` call, for example after Claude clicks a link or a site redirects. An allowed page on your domain can therefore lead to a disallowed one without the policy running.

To cover those routes, intercept requests in your driver, the code you supply that operates the browser.